Imagine that an engineer finds a research preview MCP tunnel's **Beta token** pasted somewhere that other people can read it. An Owner of the Claude Enterprise organization rotates the token, and the tunnel clients that relied on it disconnect. At that point one task from this case remains, and it also belongs to the Owner: getting in touch with the organization's Anthropic account team about the possible exposure.